Sensor readings for a greenhouse-monitoring app live in a JSON resource on a Model Context Protocol (MCP) server. The developer wants that data uploaded to Claude Platform as a file, and her current script writes it to a temporary path and then uploads from disk. The Anthropic Python SDK has a client-side helper that skips the detour. `mcp_resource_to_file`, imported from `anthropic.lib.tools.mcp`, converts an MCP resource into a file object for upload. With an initialized MCP `ClientSession` named `mcp_client` and an `AsyncAnthropic()` instance named `client`:

```python
from anthropic.lib.tools.mcp import mcp_resource_to_file

file_resource = await mcp_client.read_resource(uri="file:///path/to/data.json")
uploaded = await client.files.upload(
    file=mcp_resource_to_file(file_resource),
)
print(uploaded.id)
```

She reads the resource by URI, passes the converted object as `file`, and finds the new file's ID in `uploaded.id`. The helper is part of the `mcp` extra, which requires Python 3.10 or later.